A new hire on a home-renovation estimator's team files a bug: one server setting says `prod.example.com`, the next says `oidc-discovery.prod.example.com`, and he proposes making them match before connecting to the Claude API.

The mismatch is fine. In Workload Identity Federation with SPIRE, the trust domain and the issuer URL are independent and do not need to share a hostname:

```text
server {
    trust_domain = "prod.example.com"
    jwt_issuer   = "https://oidc-discovery.prod.example.com"
    # ...
}
```

The trust domain scopes the `sub` claim of each JWT-SVID, SPIRE's signed workload token, giving identities that begin with `spiffe://prod.example.com`. The issuer URL is where Anthropic fetches signing keys in `discovery` mode. The settings that must agree are `jwt_issuer`, the OIDC Discovery Provider's `domains` list, and the URL registered with Anthropic.